Scrolling and spreadsheets are two interface areas where Claude's computer use tool has known workarounds. The scroll action accepts a direction (up, down, left or right) and an amount, and in applications where it has no effect, keyboard alternatives such as Page Down can help. For picking individual spreadsheet cells, use the fine-grained mouse actions `left_mouse_down` and `left_mouse_up` along with modifier-key combinations. Complex spreadsheet operations might need multiple attempts even then.